**Q: As far as I remember, the Anthropic C# client for Google Cloud has no tracing built in, so I was about to write my own OpenTelemetry wrapper around it. Is that still necessary?**

Your memory is out of date. Version 0.2.0 of Anthropic.GoogleCloud, the Google Cloud package of the Anthropic C# SDK, was released on 2026-10-14 and added native support for OpenTelemetry tracing to the client. The SDK produces its own spans, the units of work that make up a trace. According to the 0.2.0 release notes, an application received those spans by adding the `com.anthropic.sdk.csharp*` source to its tracer provider. The same release offered two off switches: initializing the client with `OpenTelemetry = false`, or setting `ANTHROPIC_OPEN_TELEMETRY=false`.